**False alarms about a missing field**

Dmitri added a check to his TypeScript Agent SDK service that logs an error whenever a frame lacks `user_message_uuid`, the field echoing the `uuid` of the message a turn answers. The log fills up within minutes.

The check is too strict, because Claude Code deliberately omits the field in these cases:

- Reply frames other than the first replies (the turn's first reply, and the first after the answered message changes)
- Subagent frames
- Turns that answer none of his messages, or answer a message sent without a `uuid`
- Results that answer no message he sent, such as the zeroed result after a crashed worker process

Dmitri should treat the field as optional. His service can bind the reply when a frame does carry it and let the listed frames pass without an error.